**Q: I thought a LlamaIndex ReAct agent could write tool arguments like a Python dict with single quotes. Is that what the prompt asks for? And how does it signal that it's finished?**

The prompt forbids that form. The LlamaIndex ReAct system prompt printed in the Claude Cookbook tutorial (March 2024) tells the model to always begin with a Thought and to write Action Input, the tool's arguments, as valid JSON such as `{"input": "hello world", "num_beams": 5}`. The single-quoted version is shown as what not to do.

Two endings are allowed:

```
Thought: I can answer without using any more tools.
Answer: [your answer here]
```

```
Thought: I cannot answer the question with the provided tools.
Answer: Sorry, I cannot answer your query.
```